The continue-scan recipe of the Claude Security plugin for Claude Code stops in three cases at its git check. If HEAD differs from the scanned commit, Claude names both commits, says that `/claude-security continue the scan` works again once HEAD is the scanned commit, and adds that findings verified so far are kept until then if the run directory `runDir` holds `votes.json`. If git fails, Claude relays what it printed and says the command works again once git can read the repository. If Claude Code refuses the git command, Claude says so and that the command works again once the user allows it.